**Q: When writing an earnings update with the earnings-analysis skill from anthropics/financial-services, I assume I should use the freshest consensus available, meaning the numbers updated after the company reported. Correct?**

That is mistaken. The best-practices reference of the earnings-analysis skill, in Anthropic's earnings-reviewer plugin, says the consensus estimates in an earnings update must be pre-earnings, not post-earnings. Consensus here means the expectations, from a provider such as Bloomberg or FactSet, against which results are judged a beat or a miss. The rule appears in the timeliness checklist. The citations checklist of the same reference is consistent with it, asking that the consensus source include an "as of" date at the pre-earnings close.